`anthropic_beta_skill`, the Anthropic Terraform provider's beta resource for Claude skills, has seven read-only attributes. `id` is the skill's unique identifier and `created_at` records when it was created. `updated_at` tells when the skill's latest version was last updated, and `latest_version_id` is the ID of the newest version. The top-level `source` is `custom` for a skill that Terraform manages. `source_sha256` maps file paths to the SHA-256 hashes of files uploaded from disk, and `type` is the object type.